A systems administrator sees two containers that a colleague started to let Claude reach an internal server. He wants to know what each one does before he adds them to his team's notes.

Both are part of an Anthropic MCP tunnel stack, the kind that the mcp-tunnels plugin's `/create-docker-mcp-tunnel` command builds. The first, mcp-proxy, is Anthropic's proxy and has three jobs. It terminates the inner TLS handshake using a certificate the user controls, it validates upstream IPs, and it routes requests by hostname.

The second, cloudflared, is the tunnel agent. It makes an outbound-only connection to the Anthropic tunnel edge, and it shares the network namespace of mcp-proxy. His notes can therefore record cloudflared as the link outward and mcp-proxy as the component that handles TLS, upstream checks and routing.